A travel startup is building a trip-planning assistant on Claude Managed Agents. Its platform engineer keeps a shell script that sets up the agent, its environment and its stored secrets, and she wonders whether that setup must run again for every customer conversation.

It doesn't have to. The Anthropic Terraform provider has Managed Agents resources for exactly these pieces, and each one is created once and lasts across sessions. There are eight types: `anthropic_beta_agent`, `anthropic_beta_environment`, `anthropic_beta_vault`, `anthropic_beta_vault_credential`, `anthropic_skill`, `anthropic_beta_memory_store`, `anthropic_beta_memory` and `anthropic_beta_deployment`. Those with `beta_` in the name call a beta API.

All of them are set up in the workspace that the provider acts in, so she should confirm that this is the travel app's workspace before applying. The arguments and attributes for each type are on its Terraform Registry reference page.